A bug report landed in Mei's tracker: people running her log-search CLI by hand in an ordinary terminal were seeing a strange XML-like line under their results. She had added the line to advertise her Claude Code plugin, which is listed in `claude-plugins-official`, and it printed on every run regardless of who was calling.

The line is the `<claude-code-hint />` tag, which a CLI writes to stderr so that Claude Code shows a plugin install prompt. It is meant for Claude Code, not for humans. The fix is to write it only when one of two environment variables is set: `CLAUDECODE` or `CLAUDE_CODE_CHILD_SESSION`. Mei wraps the write in a check for one of them. A person typing the command in a plain shell has neither variable set, so the tag stays out of their view.